During a three-day trade fair, an exhibition organizer's live panel showed hourly Claude usage per label that staff had put on their conversations. A teammate then added a per-project breakdown in the C# service, and the panel started getting `400` errors.

In the usage and cost analytics API (beta header `analytics-usage-cost-2026-08-24`), grouping by a chat and session tag, `tags.claude_apps[<key>]`, follows the limits for grouping by project tag, with two differences. Grouped by that tag alone, `1h` buckets can cover up to 3 days. One difference concerns `claude_project_id`: combined with it, `time_bucket_width` (C# and Go: `TimeBucketWidth`; Java and PHP: `timeBucketWidth`) must be `1d` or not set. The other difference applies when a second tag joins the grouping.

The team can drop the project breakdown or switch to daily buckets, with `ending_at` required once a width is set:

```
group_by[]=tags.claude_apps[cost_code]&group_by[]=claude_project_id&time_bucket_width=1d
```